**Q: Got a new Windows laptop. How should I set up Claude's `ant` CLI, and is there anything to plan for?**

You can install the `ant` CLI inside Windows Subsystem for Linux (WSL), using the same curl command that macOS and Linux use. Run it in your WSL shell, then sign in:

```bash
curl -fsSL https://platform.claude.com/install/ant.sh | sh
ant auth login
```

The thing to plan for is where your code runs. Signing in stores an access token on your computer for the workspace you select. If you sign in with the CLI inside WSL, run your Claude API code inside WSL as well, so that it finds your sign-in.